**Q: When Brand Voice discovery finishes, what will I see? I'm curious whether it mentions documents that disagree with each other.**

Disagreements are part of the summary. Once the discover-brand agent (the agent that searches the connected platforms) returns, the Brand Voice plugin's discover-brand skill tells Claude to present the discovery report to the user along with a summary of four items: the total sources found and analyzed, the key brand elements discovered, any conflicts between sources, and open questions that require input from the team.